Uploads to Grace's construction-plans connector worked in Claude Code last week. Since then she has added a second server address to her Connectors Directory listing, and now the tool result contains the words "has not approved this connector's current address".

File transfers, the experimental MCP extension that lets Claude send files to a connector's tool and receive files from it, depend on host approval from Anthropic. This message means that a server URL on the listing was added or changed after Anthropic approved the hosts. Grace's fix is to request approval again.

She found the message because she read the tool result in Claude Code first. Her own logs were unlikely to explain it, since a server isn't told when Claude refuses its response.